A Claude Code session, which is a conversation with Claude about your code, can have subagents and background commands running. Someone working in the Code tab of the Claude desktop app who wants to keep an eye on that activity has a place to watch both kinds. In Claude Code Desktop, the thing to open is the tasks pane.